**Questions and answers: Uber's CISO on model capability and its stakes**

Philip Martin, Uber's Chief Information Security Officer (CISO), gave these views in an interview that Anthropic published on October 13, 2026.

*What separates frontier models from earlier ones, according to Martin?*
He pointed to their capacity to take in additional context over long time horizons and, as a result, to generate "really specific outputs."

*What context do the models read at Uber?*
For a security review or threat modeling of a service, the inputs can include the code itself, design documents and Jira issues. They can also include historical context on the service's intended purpose and what it interacts with.

*What did he foresee for teams of agents?*
Martin said he could imagine, in the not-too-distant future, one agent per service, each understanding its service very well. The agents would exchange threat model information the way the services might communicate in production: "this is my threat model, this is where my data comes from." He predicted that this effect would raise security work to the next level of efficacy.

*Does greater capability bring greater risk?*
He said it does. Speaking to leaders hesitant about the monitoring that frontier models require, Martin called AI adoption a business imperative with real benefits for businesses and people. He also saw real potential for harm, with stakes that rise as models grow more capable and handle more complex, autonomous work.

*How does Uber reconcile safeguards with protecting its own information?*
Uber worked with Anthropic's team on Enterprise Frontier Safeguards. Martin said they balance Anthropic's goal of preventing misuse of its frontier models against Uber's need to protect customer data, trade secrets and other proprietary information. The safeguards are in place, while Anthropic cannot access Uber's data without Uber's permission.